Version pinning affects how a risk detection fix is finished in Claude Managed Agents. Some coordinators and clients may pin the flagged agent's old version, meaning the one from before the fix. An administrator updates any that do. This belongs to the final investigation step, alongside interrupting running sessions and updating the tools of, or archiving, each existing session. An archive can't be undone and can lose the session's files.